Describing an existing shopping or merchant agent means answering concrete questions. Does one model, a router or a hand-off own the conversation (Loop)? Where does each rule live (Rules)? Can any tool place an order, charge or apply a change (Tools)? What varies within a conversation, where are cache marks, and what usage does turn two report (Request)? Which text reaches the model, after what processing (Content)? Writes, Figures, UI, Sessions and Evals bring the total to ten rows. Together they form the agent map in `/review-commerce-agent`, from the commerce-builder plugin in anthropics/commerce-agents.